The Legistry connector for Claude lists paired create and finalize tools for four document types used by German GmbH and UG companies:

- `create_arbeitsvertrag` and `finalize_arbeitsvertrag` for employment contracts
- `create_darlehensvertrag` and `finalize_darlehensvertrag` for loan contracts
- `create_managementvertrag` and `finalize_managementvertrag` for management contracts
- `create_gesellschafterbeschluss` and `finalize_gesellschafterbeschluss` for shareholder resolutions

These are the same four kinds of document that the listing says Claude can draft.